**My helper appends a `browser_state` block to everything the agent returns, once per tab, and marks none as active. Why would the API object?**

That helper breaks several rules. In Claude's browser use tool (`browser_toolset_20260801`), `browser_state` is the block that reports open tabs, and the Claude API answers with `invalid_request_error` when:

- it is on an `is_error: true` result, or on a result that doesn't answer a browser member call
- a result contains more than one
- a non-empty `tabs` lacks exactly one `active: true` entry
- a `tab_id` is duplicated
- a field is over its limits

Send a single block listing all tabs, on successful browser results only:

```json
{
  "type": "browser_state",
  "tabs": [
    { "tab_id": "tab-1", "title": "Documentation", "url": "https://example.com/docs", "active": true },
    { "tab_id": "tab-2", "title": "Pricing", "url": "https://example.com/pricing" }
  ]
}
```